**Which check shows who still has to approve a pull request?**

To see whose approval a GitHub pull request is still waiting on, look for the check named **Claude Approvals**. The check and Claude's comment can both be absent, because a run that can't happen may leave no trace on the pull request. In that case, begin with the causes you can inspect yourself, including draft status and the location of the policy file, and then ask an Owner or Claude Ship admin to review your Claude organization's settings.